**An unexpected tool call error as a sign of an outdated MCP cache**

Suppose a Model Context Protocol (MCP) client calls a tool from its cached `tools/list` result and gets a surprising error saying the method was not found or the parameters were invalid. Such an error suggests that the server's data has changed. The client MAY fetch the list again right away, without waiting for the cached copy to expire. SEP-2549 (created 2026-04-09, status Final, kept as a historical record) permits this for any reason to believe the data changed, even when the `ttlMs` time-to-live in milliseconds has time left.